**`/plugin install <plugin>@<marketplace>` in Claude Code**

`/plugin install` installs a plugin from a marketplace, and its argument joins two names taken from the marketplace's `marketplace.json` catalog. The part before the `@` is the `name` of the plugin's entry. The part after it is the top-level `name` of the file.

```text
/plugin install code-formatter@your-marketplace
```

Here `code-formatter` is the entry's `name` and `your-marketplace` is the top-level `name`.